A campaign that wants to demo a product, educate an audience or generate leads through an owned channel can run webinars, judging them by registrations, attendance and pipeline. One aiming at brand awareness or thought leadership can produce a podcast and watch downloads and subscriber growth. Either choice carries a high effort rating, and no other owned channel receives that rating in the Channel Selection Guide of the campaign-plan skill, which ships in Anthropic's marketing plugin.